Weather station readings take about a minute to fetch in a sailing route planner, and the developer usually answers such calls with "still working" and fills in the data later. Now some calls come from code that Claude wrote.

That habit has to stop for those calls. With programmatic tool calling on the Claude Messages API, a `tool_use` block whose `caller` field names code execution is a call that Claude's code made. Such a call can't be async, so a running result (the "still working" answer of async tools) isn't an option. The app waits for the readings and replies with a final result.

Other async work isn't blocked. If a tide model that Claude started earlier as an async call has finished, its late result can travel in the same message as the final result. While the run of Claude's code is unfinished, that message holds only `tool_result` blocks.